A platform engineer at an online furniture store routes everyday Claude API traffic through a company gateway, configured in his shell's environment. He is about to remove some departed colleagues from the Anthropic organization and doesn't want the gateway to receive his administrator credential.

The variable naming the gateway is `ANTHROPIC_BASE_URL`. If it stays set, the proxy or gateway named there gets the admin token. After logging in with the `ant` CLI under an `admin` profile with the `org:admin` scope, he clears the variable before exporting the OAuth token for the Admin API:

```bash
unset ANTHROPIC_BASE_URL
export ANTHROPIC_AUTH_TOKEN=$(ant auth print-credentials --profile admin --access-token)
```

One step remains afterward. Once he has unset `ANTHROPIC_AUTH_TOKEN` and switched profiles back, he sets `ANTHROPIC_BASE_URL` again or closes the shell. Until then, calls from that shell skip the company gateway.